A drone-survey firm prototyped its roof-report agent on the Claude API, with a small server that gets called when the agent stops for input. Now the firm wants to run on Claude Platform on AWS, and the developer has pencilled in a polling loop in case those calls are unsupported there.

Availability gives no reason for the fallback. The calls are Claude Managed Agents webhooks, and Claude Platform on AWS has the same listed support as the Claude API:

| API | Status | Models |
| --- | --- | --- |
| Managed Agents | Beta | All models |

The feature remains beta after the move, and `managed-agents-2026-04-01` is the required beta header. An occasional reconciliation pass is still useful if the firm must observe every transition: webhooks aren't a durable log, and an event is dropped after its last delivery attempt fails.